The send loop of `VirtualMic`, the virtual microphone class in the Zoom plugin's Windows Video SDK example, paces itself with `std::chrono::steady_clock`. It records the clock at the start of each chunk, measures how long the work took, and sleeps for 20 ms minus that time. The sleep happens only if the remainder is positive.

```cpp
auto chunkInterval = std::chrono::milliseconds(20);
auto startTime = std::chrono::steady_clock::now();
// ... read and send chunk ...
auto elapsed = std::chrono::steady_clock::now() - startTime;
auto sleepTime = chunkInterval - elapsed;
if (sleepTime.count() > 0) {
    std::this_thread::sleep_for(sleepTime);
}
```